**Advance notice before an Enterprise Admin Console sign-in lapses**

During the final 7 days before an Enterprise Admin Console sign-in expires, Claude Code warns you. This warning was added on December 14, 2026, in version 2.1.347. You see it when Claude Code starts, and `claude -p` runs write it to stderr. To look up the date yourself during that window, run `claude auth status`.